A product marketer at a scheduling-software company has forty interview transcripts, two survey exports and a pile of support tickets. She has been reading them one at a time, highlighting phrases, and she suspects she keeps missing themes that only show up across files. Claude fits this job. Given all of a team's research together (interviews, surveys, support tickets, sales call notes), Claude analyzes it simultaneously and spots behavioral trends across hundreds of data points that a file-by-file review would miss. It then builds customer personas, which are profiles of the main customer types, based on how people actually use the product rather than on assumptions. She uploads the files to Claude and asks it to work out what kinds of customers the company has from their real behavior and problems.